**`$ARGUMENTS[N]` and `$N` in Claude Code skills**

`$ARGUMENTS[N]` is a Claude Code skill placeholder that picks out a single argument by index, counting from 0. `$N` is its shorthand, so `$0` equals `$ARGUMENTS[0]` and gives the first argument, and `$1` gives the second. Indexed arguments follow shell-style quoting, which means a multi-word value has to be wrapped in quotes to count as one argument.

```text
/my-skill "hello world" second
```

This invocation expands `$0` to `hello world` and `$1` to `second`.